Kofi owns a small translation agency. A new client's contract says nothing about the most he could be made to pay if a job goes badly, and he wants a sentence he can propose adding.

The gotchas file for the contract-review skill in Anthropic's Small Business plugin addresses this case. It says that when a contract contains no limitation-of-liability clause, exposure is uncapped under default law. It describes standard practice as capping liability at the fees paid in the prior 12 months.

The wording it has Claude suggest is: "Each party's total liability shall not exceed the fees paid or payable in the 12 months preceding the claim." The sentence applies to each party, so it would cover both Kofi and his client. The plugin does not provide legal advice, so Kofi should review the language before using it, with a qualified professional where appropriate.